**No `helm` install to query: naming the release of a Compose tunnel**

On a Linux host where the Claude Enterprise MCP tunnel stack runs under Docker Compose, `helm list -n mcp-tunnel` is not the lookup to use, since that command covers installs made with `helm`. Releases are still listed by Helm chart version, and each one lists digests for its images. The link from your deployment to one of those releases is the set of image digests recorded in the deployment directory's `.env` file.